**`enable_count`** reports the distinct accounts that enabled a skill on the requested day, for claude.ai only. It is the skill analog of plugin `install_count` and comes from the Claude API's beta Get Skill Usage endpoint (`GET /v1/organizations/analytics/skills`; Claude Enterprise, `read:analytics` scope). The count is org-wide. It is null when enable reporting is not enabled for the organization, when `group_by[]` or `filter[]` scopes the request to `user_id`, `rbac_group_id` or `product`, and in date-range rollup mode (`starting_date`/`ending_date`), where summing days would double-count members who enable the skill on several days.